Picture two principals calling Claude Platform on AWS. The first holds `AnthropicLimitedAccess`. The second has a hand-written IAM policy that allows `aws-external-anthropic:CreateInference` and nothing from AWS STS, and it receives a 403 `permission_error` whose message names the denied action. The difference is a pair of STS permissions that every caller needs, with SigV4 or an API key. `AnthropicLimitedAccess`, `AnthropicFullAccess`, `AnthropicReadOnlyAccess`, and administrator access already carry the pair, whereas a custom policy has to add it explicitly. The missing actions are `sts:GetWebIdentityToken` and `sts:TagGetWebIdentityToken`, and lacking either one triggers the error.